**How to dictate a prompt in Claude for iOS or Android**

*Steps for speaking a message in the Claude phone app?*

Dictation converts your speech into a written prompt, and it works the same way in Claude for iOS and Claude for Android:

1. Open the app and start a new chat with Claude.
2. Tap the microphone icon, which sits on the right side of the chat input field.
3. Say your prompt.
4. Tap the arrow icon to send it.

On your first use, the app has you select a preferred language after you tap the microphone. If you decide not to send what you said, tap the "X" icon rather than the arrow. A sent prompt appears as text in the chat window, and Claude replies in text.